**Does Claude need a written summary of its tools?**

While tidying a veterinary clinic's appointment assistant, a developer finds a long block in the system prompt: "You can look up a pet's record. You can list open slots. You can reschedule a visit." Each sentence mirrors a tool defined in the same Claude API request, and she wonders whether removing the block would leave Claude unaware of them.

It would not. Tool schemas, the definitions passed in `tools`, already render into the request. Prose that restates them only inflates the prefix, the opening part of the prompt sent on every call. Delete the recap.

Because this edits `system`, apply it to new conversations only where the application allows. A conversation already in flight pays for a restarted cache and, on models that run the preserved-thinking check, gets invalid thinking blocks in its history.